Lena left Claude Code working in a plain terminal, with no IDE connected, and went to refill her coffee. On her return, one command had been refused, and several later ones were refused too without her being asked.

She had Code Mode turned on, the experimental Claude Code feature in which Claude writes JavaScript that makes tool calls. With no IDE connected, a permission prompt for one of those calls can show a countdown:

```text
Claude Code will automatically block this request in 1:59, to avoid holding up an unattended session
```

If the countdown ends unanswered, Claude Code refuses that call. From then on, later calls that would have shown a countdown are refused with no prompt at all. Lena gets the prompts back by sending Claude a message. To avoid the refusals next time, she needs to answer each prompt before its timer runs out.